**Code review: a script that switches Claude Code accounts**

```bash
claude auth logout
echo "$CODE" | claude auth login
```

**Line 1.** Watch the output of this command. Claude Code can print `Your account or API key may still be in the config file. Run claude auth logout.` That means the process was signed out, but Claude Code couldn't confirm that `~/.claude.json` no longer holds the account: either the save didn't land, or the file couldn't be read back for checking. An API key that a Console login created on Linux or Windows may remain there too. Running `claude auth logout` in the shell once more retries the save.

**Line 2.** Piping input into `claude auth login` is one way to get `Couldn't start the local listener that receives the browser sign-in. Try again.` The listener is the port on `127.0.0.1` where the browser returns the sign-in result, and this message means the sign-in stopped. The first step is to rerun the command. If it fails identically, run `claude auth login` in a terminal so that it can take a pasted code, or drop the browser from the flow.

**Suggested change.** For a claude.ai subscription, run `claude setup-token` on a machine where sign-in works and supply the token it prints:

```bash
export CLAUDE_CODE_OAUTH_TOKEN="<token>"
```

Otherwise, set `ANTHROPIC_API_KEY` to a key from the Claude Console.

**Version note.** Before v2.1.305, a port that couldn't be opened halted sign-in at once and showed no sign-in URL, with text such as `Failed to start OAuth callback server: Failed to start server. Is port 0 in use?`. A machine on such a version needs either an update followed by a new sign-in, or a token or API key.